A developer who wants both an automated tool loop and incremental output from Claude should check the SDK language first. Code written in Ruby, Java, Go, C#, TypeScript or Python can have both. PHP is the exception among the SDKs that ship a runner: the loop is automated there, but streaming is not currently offered with it. The capability in question is the streaming mode of the SDK tool runner, which is in beta.